**Sequential execution of browser member calls**

Sequential execution is the rule for member calls (individual operations such as `navigate` or `read_page`) that the browser use tool, `browser_toolset_20260801`, returns in one turn on the Claude API. Your application runs them one at a time, following their order in the response. The reason is dependency: a later call usually needs the state that an earlier one created. A `read_page` listed after `navigate`, for example, is meant to read the page that `navigate` loaded. The response shape matches parallel tool use, but these blocks are not run concurrently.